To authenticate telemetry exports from the Claude for M365 add-ins (Excel, PowerPoint, Word, and Outlook) to your own OpenTelemetry collector, send the credential as a header and keep it out of the URL. Embedding a user name or password in the collector's address is one of the faults that make the add-in refuse that address. The URL alone belongs in `otlp_endpoint`, and the setting meant for the credentials is `otlp_headers`.